**datadog, grafana, pagerduty and sentry plugins**

The datadog, grafana, pagerduty and sentry plugins are among the monitoring and incident plugins for @claude (Claude Tag) in anthropics/claude-tag-plugins.

- The datadog plugin covers logs, metrics, monitors, dashboards, SLOs, events, traces and incidents.
- The grafana plugin covers dashboards, datasource queries, alerting, annotations and folders.
- The pagerduty plugin covers incidents, who's on-call, schedules, escalation policies and services.
- The sentry plugin covers issues, events, projects, releases and stats.